**When I ask Claude to help debug the Managed Agents MCP server quickstart, what is it supposed to do before touching any code?**

It is supposed to invoke the `/claude-api` skill first. The CLAUDE.md file of the MCP server (TypeScript) × Claude Managed Agents quickstart, in anthropics/claude-quickstarts, gives Claude that instruction for any request to set up, extend or debug the server. The skill loads the full Managed Agents API reference, which covers agents, sessions, events and environments. CLAUDE.md says to treat that reference as the source of truth for any SDK call, and it adds: "Don't guess field names."